Anthropic Human Review lets a small Anthropic team review what automated safety monitoring finds. On Claude Platform (the Claude API, set up in the Claude Console), a workspace on Anthropic-managed storage controls it through the question **Who reviews flagged cases?**, if the Claude Console shows that question. Selecting **Anthropic** turns the review on, and selecting **My organization** turns it off. Either change takes up to 2 hours to apply.